A contracts manager receives hundreds of agreements from a newly acquired company. Some will transfer automatically, others need the counterparty's permission, and he wants a consistent way to group them.

The integration-management skill from the corporate-legal plugin (Anthropic's anthropics/claude-for-legal repository) sorts contracts into four tiers:

- Tier 1: a Required Consent, meaning one named in the purchase agreement's Required Consents schedule.
- Tier 2: material and consent-required.
- Tier 3: has a change-of-control (CoC) provision.
- Tier 4: auto-assigns.

Each contract entry also classifies how assignment works:

```yaml
  assignment_mechanism: "[auto-assign / consent-required / coc-provision / silent]"
  tier: 1   # 1=Required Consent, 2=material+consent-required, 3=CoC, 4=auto-assign
```

The tracker notes where the contract list came from as well, with a `source` of `repository`, `manual-upload` or `disclosure-schedule`. The manager imports, tiers and classifies his list by running the skill with the `--contracts` flag.